**Q: For the Cloudflare Workers guide in mcp-server-dev, the template path is the only thing that might change underneath it, correct?**

No, there are two such dependencies. Anthropic's mcp-server-dev plugin keeps a `versions.md` file of version-sensitive claims, and two of its rows point to `deploy-cloudflare-workers.md`, a reference in the `build-mcp-server` skill.

One is the template path you mention, `cloudflare/ai/demos/remote-mcp-authless`. The other is Cloudflare's `agents` SDK together with its `McpAgent` API. Both rows were last verified in 2026-03. Someone updating the skill is meant to check both items first, along with the other pins in the file.